**Web Search or Research? Comparing two ways Claude looks beyond a recipe card**

A handwritten recipe uploaded to Claude does not always hold everything you want to know. Two features bring in outside information, and they suit different jobs.

**Web Search: filling gaps.** Use it when ingredients or steps are missing or damaged, as with a water-damaged ingredient list. Enable Web Search, then state that you want Claude to search online for traditional recipes and fill the gaps based on what is still visible and on authentic preparation methods. People on the new Claude experience will find no web search toggle, because there Claude searches the web when it helps.

**Research: the full context.** Research is the feature for a more thorough deep dive. It pulls from all relevant connected tools and the web and returns a comprehensive answer with citations. For a recipe, Claude can draw on culinary databases, historical sources and your own saved recipes across connected tools, then synthesize everything into a cited report.

| | Web Search | Research |
|---|---|---|
| Recipe use | Fill in missing ingredients or steps | Learn the full context around the recipe |
| Turning it on | Enable Web Search (no toggle in the new Claude experience) | Enable it from the (+) menu in the chat bar |
| Sources | The web | Relevant connected tools and the web |

Allow time for Research. Most reports finish in 5 to 15 minutes, and a complex investigation can take up to 45 minutes. Claude works in the background as it searches.